**Q: I looked for a `/v1/messages` URL for Claude on the Google-managed side of Google Cloud and couldn't work it out. How is that endpoint put together?**

On Google Cloud (Google managed), you create a Claude message by sending a POST request to a URL that ends in `:rawPredict`, not in `/v1/messages`. For `claude-opus-5-5` it is:

```
https://aiplatform.googleapis.com/v1/projects/$ANTHROPIC_VERTEX_PROJECT_ID/locations/global/publishers/anthropic/models/claude-opus-5-5:rawPredict
```

Read the path from left to right. After the host `aiplatform.googleapis.com` and `/v1` come the project ID (`projects/$ANTHROPIC_VERTEX_PROJECT_ID`), the location (`locations/global`), the publisher (`publishers/anthropic`) and the model (`models/claude-opus-5-5`). The method, `:rawPredict`, is attached to the model ID with a colon.